Labeling a field and bounding its value do not require separate attributes in PHP, even though the two are handled differently. With Claude's structured outputs (responses that match a JSON schema), the label "Age in years" travels to the API in the schema. The range 0 to 150 is stripped out by the Claude PHP SDK, added to that label's text, and used to validate the reply. All three arguments, `description`, `minimum` and `maximum`, fit in one `#[Constrained]` attribute:

```php
#[Constrained(description: 'Age in years', minimum: 0, maximum: 150)]
public int $age;
```